**`Incompatible auth server: does not support dynamic client registration` with a `headersHelper`**

In Claude Code versions before v2.1.248, this message could appear for a Model Context Protocol (MCP) server whose `headersHelper` command supplied the `Authorization` header. Those versions ran OAuth discovery for such a server, and the discovery could fail with this text instead of reporting that the credential had been rejected. From v2.1.248 on, a 401 or 403 in that situation is reported as `Server rejected the Authorization header minted by the configured headersHelper`.